Halfway through fixing login for a milk-collection scheduling tool, a developer at a dairy cooperative realizes she started at the end. She is filling in login addresses that the network can't carry yet.

Her tool is an MCP server behind an MCP tunnel in Claude Enterprise, and OAuth setup for it runs in this sequence:

1. Register your own OAuth client with the authorization server, if you need one.
2. Pick how Claude finds the OAuth endpoints: Tunnel OAuth configuration (a connector setting holds the URLs) or split metadata (the metadata documents list one hostname for browsers and a tunnel hostname for Claude).
3. Add a tunnel route to the authorization server. Both methods depend on it.
4. Apply the change to the running tunnel stack.
5. Finish the method from step 2, and leave the other one alone.

She goes back to step 3, since the route comes before either method's final steps.